**`claude auth login` and `claude auth logout`**

`claude auth login` signs you in to your Anthropic account from the Claude Code CLI, and three flags adjust it. `--email` pre-fills your email address. `--sso` forces SSO (single sign-on) authentication. `--console` signs in with Anthropic Console, so billing is for API usage instead of a Claude subscription. If managed settings require a Claude apps gateway sign-in, use no flags, in a terminal, on v2.1.316 or later. `claude auth logout` logs out of the account.

```bash
claude auth login --console
claude auth logout
```